On Amazon Bedrock, client-side fallback (the Claude SDK middleware that resends refused requests to models you list) is in beta on the Messages API for Claude Fable 5.1, Mythos 5.1, Fable 5, Mythos 5, Opus 5.5, Opus 5, Sonnet 5.5, and Haiku 5.5. Absent from this list are Claude Fable 5.2, Mythos 5.2, Opus 5.6, and Sonnet 5.6. The separate Amazon Bedrock (bedrock-runtime) option does list those four.